**I'm moving my list-skills script from api.anthropic.com to Microsoft Foundry. Do I only swap the hostname?**

The path and the authentication header change too. On Microsoft Foundry, the beta List Skills endpoint sits under `/anthropic/v1/skills` on your resource's host, and the key travels in an `api-key` header where the `api.anthropic.com` request uses `Authorization: Bearer`.

```bash
curl https://$ANTHROPIC_FOUNDRY_RESOURCE.services.ai.azure.com/anthropic/v1/skills \
    -H 'anthropic-version: 2026-10-21' \
    -H "api-key: $ANTHROPIC_FOUNDRY_API_KEY"
```

`ANTHROPIC_FOUNDRY_RESOURCE` supplies the first part of the hostname, and `ANTHROPIC_FOUNDRY_API_KEY` holds your Foundry key, sent with no `Bearer` prefix. The `anthropic-version: 2026-10-21` header can stay exactly as your script already has it.